**My understanding is that having a `tsconfig.json` gets me a type-checking hook suggestion from the Claude Code setup plugin. Correct? And does it do anything similar for tests?**

That's correct, and tests have a matching rule. The claude-automation-recommender skill in the claude-code-setup plugin gives Claude a quick reference from detected files to hooks, which are commands that run automatically on Claude Code events. When a project contains `tsconfig.json`, Claude is told to recommend type-checking on Edit; the skill's TypeScript entry describes this as a PostToolUse hook that runs `tsc --noEmit`. When a project has a test directory, the recommendation is a hook that runs the related tests on Edit. The stated value is catching type errors immediately and getting immediate test feedback on changes.